Through the Claude API, two interfaces carry multilingual support: the Messages API and Managed Agents. Each is marked with the status Available, and each covers all models. Multilingual support means that Claude takes input and produces output in languages other than English, such as Arabic, Bengali or Indonesian. A developer working directly with the Claude API can therefore build a multilingual product on either interface and pair it with any Claude model.